**Do I need a lookup table to translate Activity Feed IDs into Plugins API IDs?**

No translation is needed. In Claude Enterprise, the plugin, version and marketplace IDs in plugin events on the Compliance API Activity Feed are the same IDs that the Plugins API returns.

Your matching code should still tolerate a miss. An event can name a marketplace that `GET /v1/organizations/plugin_marketplaces` doesn't list, such as a marketplace of plugins that Anthropic publishes. Two events also need special handling: `plugin_installation_preference_updated` identifies the plugin by `name` and `marketplace_id` instead of `id`, and the `plugin_version` in `claude_plugin_security_scan_completed` is not a version ID.